**Credentials and signatures in Zoom Scribe integrations**

Zoom AI Services Scribe handles file and storage transcription. The partner-built Zoom plugin in the anthropics/knowledge-work-plugins repository includes a Scribe troubleshooting guide, "Common Drift and Breaks", and three of its entries concern secrets that look right but do not work.

The first entry covers authentication that fails although the credentials appear correct. Four causes are named as likely. The developer may have taken the wrong credential pair from the portal, the JWT (JSON Web Token) may have expired, Build-platform credentials may have been mixed with non-Build Zoom app credentials, or the key/secret pair may look valid without being authorized for AI Services Scribe. To narrow these down, the guide says to check the `iss` value, the `exp` window and the current credential labels in the portal. One response deserves particular care:

```json
{"code":124,"message":"Invalid Access token"}
```

According to the guide, this is a real upstream auth failure and should not be handled as a transport problem.

A second entry explains why a health check can report that credentials exist while API calls still fail. The likely cause is an environment file holding literal placeholders such as `${ZOOM_API_KEY}` or `${ZOOM_API_SECRET}`. Credentials should count as present only when they are real values rather than unresolved shell placeholders, and the app should fail fast with a clear credential error before attempting Zoom calls.

Webhook verification is the third case. The current sample pattern uses the `x-zm-signature` and `x-zm-request-timestamp` headers with HMAC-SHA256 and a `sha256=` prefix. When verification fails, the guide asks whether the raw body was captured before JSON parsing, whether the timestamp header was included in the signed string, and whether the shared secret matches the job notification config.